**My Claude Code conversation is huge by now. If `/btw` sees all of it, isn't every side question going to be expensive?**

Not while the conversation's prompt cache is warm. `/btw` is the Claude Code command for asking a side question that isn't added to the conversation history, and it does see the whole conversation. With a warm prompt cache, though, a side question asked in the terminal overlay about the main conversation costs little beyond the answer itself.

Keep the conditions in mind. The low cost applies when the cache is warm, the question is asked in the overlay, and it concerns the main conversation.